**My Claude Managed Agents stream is showing `agent.thinking` events with nothing readable in them, then an `agent.thread_context_compacted`. Is something stuck or broken?**

Neither event indicates a fault. In Claude Managed Agents (beta), `agent.thinking` signals that the agent is making forward progress through extended thinking. It is a progress signal only and does not carry the thinking content, so a client cannot read the agent's reasoning from it. It suits a "working" indicator in your interface.

`agent.thread_context_compacted` reports that the conversation history was compacted to fit the context window. What you are waiting to display arrives in `agent.message`, the event that holds the agent's response content blocks.